Partway through helping someone, Claude may determine that it lacks a piece of information required for a good answer. An application built on the Claude API can prepare for that moment by supplying ordinary Python code that runs automatically once Claude decides it needs the extra data. Code set up this way is called a tool function. It is a plain Python function, and the trigger for running it is Claude's decision that more information is needed.